**Foundry on Azure: what can use extended thinking?**

*Azure-hosted Microsoft Foundry. Which Claude models? And if I want Opus 4.5?*

Just one model: Claude Haiku 4.5, with status available through the Messages API. No other model is listed for extended thinking (the legacy per-request budget set by `thinking.type: "enabled"` and `budget_tokens`) on Foundry hosted on Azure. For Claude Opus 4.5 with a budget, look at the other hosting option, Microsoft Foundry hosted on Anthropic, where it is available alongside Claude Haiku 4.5. That option also lists Claude Opus 4.6 and Claude Sonnet 4.6, though as deprecated. So on Foundry the hosting option decides your model choice for this feature.